**I assumed Claude Code stops working once my claude.ai login ends. So why is usage showing up on my Claude Console organization?**

Claude Code doesn't necessarily stop. When your claude.ai login ends, it can continue on the sign-in from `ant auth login`, and usage under that sign-in is billed to your Claude Console organization.

Claude Code 2.1.319 (November 6, 2026) made this easier to notice in two ways. It added a warning when your claude.ai login ends and Claude Code carries on with the `ant auth login` sign-in. It also added a line at startup that names the Claude Console organization being billed, in a case where Claude Code uses that sign-in.